**Incident review: truncated output after a coding agent left Claude Sonnet 4.6**

*What happened.* Our coding agent calls the Messages API through the Python SDK. We changed its model from `claude-sonnet-4-6` to `claude-sonnet-5-6` and touched nothing else. No request failed, but some responses stopped with `stop_reason: "max_tokens"` before producing any text.

*Cause.* The agent never sent a `thinking` field. On Claude Sonnet 4.6, that omission means no thinking, as it does on Sonnet 4.5, Sonnet 4 and Haiku 4.5. Claude Sonnet 5.6 runs the same request with thinking and returns no error. It accepts only adaptive thinking, a mode in which the model determines when and how much to think, and thinking can't be disabled. Thinking uses output tokens, so our limit of 4,096 had to cover it too.

*Fix.* We applied the four changes for code that ran without thinking:

1. Send `thinking={"type": "adaptive"}`. Omitting the field is equally valid.
2. Begin at `low` effort.
3. Raise `max_tokens`. For coding, agent and document workloads, the recommendation is to move to Claude Sonnet 5.6 and add about 16,000 at `low` effort.
4. Handle thinking blocks in responses.

```python
client.messages.create(
    model="claude-sonnet-5-6",
    max_tokens=20000,
    thinking={"type": "adaptive"},
    output_config={"effort": "low"},
    messages=[{"role": "user", "content": "..."}],
)
```

*Follow-up.* A second job, which refactors large files, had a limit of 8,000. Adding about 16,000 brings it to roughly 24,000. The SDK requires a streamed response when the limit is greater than 21,333, so that job has to switch to streaming, while the 20,000-token call above does not.